The default of `web_tools.enabled` (`CMA_WEB_TOOLS__ENABLED`) on a self-hosted Claude Managed Agents server depends on the rest of the configuration. It is `false` when no other `web_tools` setting is present, and it becomes `true` once another one, such as `web_tools.max_content_tokens` or `web_tools.allowed_domains`, is set. The value determines whether agents can use the two web tools, `web_search` and `web_fetch`.